**I heard async tools in Managed Agents are only for the Claude 5 generation, and not for Haiku at all. Is that so?**

Both claims are slightly off. Claude Opus 4.8 is listed as supporting async tools in Claude Managed Agents, and it is the only Claude 4-generation model on the list. Claude Haiku 5.5 is supported too, as the only Haiku model listed.

You can use either one on all three platforms that offer this beta feature: the Claude API, Claude Models on Google Cloud (Anthropic managed), and Claude Platform on AWS. The model IDs listed for the feature are `claude-opus-4-8` and `claude-haiku-5-5`. If your agent runs on another Claude 4-generation or Haiku model, move it to a listed model before relying on async tools to keep working during tool calls.